When every single Claude API call to Fable 5, 5.1 or 5.2 or to Mythos 5, 5.1 or 5.2 fails with `400 invalid_request_error`, including well-formed ones, look at account settings first and the payload second. The error text "In order to access this model, your organization or workspace must have data retention enabled." points to the cause. These models need 30-day data retention, and a shorter period on the organization or workspace blocks all requests. That includes zero data retention (ZDR), which works with them only under Anthropic's express authorization.